An organization that runs Claude Desktop on 3P, the configuration for third-party inference, may want requests to go straight to Anthropic's Claude API rather than to a cloud-provider-hosted Claude deployment. That choice changes where data travels: inference traffic leaves the cloud provider's boundary for Anthropic's API endpoints, and the statements about data residency and compliance published for Claude Desktop on 3P don't cover this arrangement. An administrator selects it by giving the `inferenceProvider` key the value `anthropic`.